The On-Call Kit's `eval/replay.md`, from Anthropic, admits a gap in its three weekly metrics (on-call health, the rubber-stamp fraction and the "bad change escaped" counter). How well Claude triages within an incident is partly judgment, framed as "what fraction of this investigation did the human still have to do?", and it starts out as vibes. The replay protocol, which grades diagnoses of past resolved incidents, turns that into a number when a team needs one. The three metrics are tracked every week regardless.